A contractor writing a client library for a university's lecture-replay portal has mapped the calls that list, create, read, edit and delete a collection of recordings. He wonders whether anything else operates on the collection itself. The Zoom Events API has one more such operation for a Video On-Demand (VOD) channel, summarised as "VOD channel actions". The Zoom plugin, a partner-built Claude plugin in Anthropic's knowledge-work-plugins repository, lists it in its Events reference:

```
POST /zoom_events/hubs/{hubId}/vod_channels/{channelId}/actions   vodChannelActions
```

It is a POST to the `/actions` sub-path of a specific channel, so it needs both the hub ID and the channel ID, and its operation ID is `vodChannelActions`. The full URL begins with `https://api.zoom.us/v2`. Scopes are defined per operation, and the API Hub operation page shows the exact ones.